**Worked example: pricing token counts the way Anthropic's Sonnet benchmarks do**

Suppose a batch of test requests on Claude Platform records 3 million uncached input tokens and 1 million output tokens. These counts are invented for the exercise. The goal is to price them at the rates Anthropic uses in its cost and intelligence benchmarks.

*Claude Sonnet 5.* The benchmark rates are $2 USD per million tokens of input and $10 USD per million tokens of output. Input comes to 3 × $2 = $6, output comes to 1 × $10 = $10, and the sum is $16 USD.

*Claude Sonnet 5.5.* Anthropic's runs dated September 24, 2026, use input and output prices identical to those of Claude Sonnet 5, at $2 and $10 per million. The same counts therefore also total $16 USD.

*Adding cache reads on Claude Sonnet 5.5.* Assume the requests also read 20 million tokens from the prompt cache, and leave cache writes out of this exercise. At the model's current cache-read price of $0.10 USD per million tokens, that adds $2, for $18 USD in all. The launch price of $0.20 USD per million would have added $4. Anthropic's September 24 figures use the lower, current price on the token counts logged for each run. The $0.10 rate belongs to Claude Sonnet 5.5, and other models have their own cache-read prices.

One qualification goes with any September 24, 2026, figure you cite. The model tested was a pre-release build of Claude Sonnet 5.5, and it answered without a fallback model stepping in on any attempt.